**Attributing a Claude API request to an end-user or reseller customer**

Suppose a platform makes a Messages call on behalf of one of its end-users and wants that call attributed to the user. If the user has a user profile (the beta `BetaUserProfile` record in the Claude API), the platform takes the profile's `id` and sends it with the request. The same works for Message Batches requests and token counting requests. The header that carries the ID is `anthropic-user-profile-id`.